**Sign-in and permissions in the Tines 3B connector**

The Tines 3B connector for Claude uses OAuth for sign-in, and each user signs in with their own 3B account. Its Claude marketplace listing spells out the consequence: Claude acts with that user's permissions, across the spaces that the user can access. Tines 3B is a platform for building agents, apps, and automations, and the connector lets Claude work in the user's tenant there.